The `for comment in user_comments` loop in Anthropic's binary moderation example for the Claude API (Python) branches on the flag returned by `moderate_message`. A violation prints the joined categories and the explanation, and a clean comment prints "No issues detected." The matching loop for `assess_risk_level` has no such branch: it always prints the risk level, then adds categories and explanation only if they are present.

```python
for comment in user_comments:
    print(f"\nComment: {comment}")
    violation, violated_categories, explanation = moderate_message(
        comment, unsafe_categories
    )

    if violation:
        print(f"Violated Categories: {', '.join(violated_categories)}")
        print(f"Explanation: {explanation}")
    else:
        print("No issues detected.")
```